**Q: Zapia is strictly a shopping bot, isn't it?**

It does more than shopping. Commerce is the focus of Zapia, the Claude-based AI assistant that BrainLogic built for Latin American consumers, with product discovery, purchase assistance, customer support and local business search among its capabilities. Anthropic's case study adds that Zapia can help with many other localized tasks. The examples given are schoolwork using regional curricula, entertainment recommendations and news summaries.